**Q: Backdrop plugin for Claude Desktop: what components ship with it?**

One component is listed. On Backdrop's page in the Claude marketplace, the "What's included" heading has a single entry, `register.tsx`, and the component type given for it is Hook. No other components appear under that heading. For context, Backdrop is made by BasaltLabs and provides an open gallery of animated backgrounds for Claude Desktop. A user picks a background and pastes its command, and the background then moves behind the chat in the Code tab.